Before an MCP server in your private network can be reached through Claude Platform's MCP tunnels, you need approved access and a pair of containers. Access comes by request, because the feature is a research preview. The containers are Anthropic's proxy, which routes requests, and Cloudflare's open-source connector cloudflared, and both run on your side of the network. Together they are called the tunnel stack. This description applies to Claude Platform, and MCP tunnels in Claude Enterprise are documented separately.